The `ant__` naming rule in Claude Managed Agents (beta) is enforced at session creation with a 400. A new session is refused when a custom tool named `ant__...` sits on any of these:

- the session's agent, judged after any overrides
- an agent in its roster, the agents it can delegate to
- an agent in `workflows.predefined_agents`, the list available to dynamic workflow runs

Sessions that already exist go on.